A founder of a small design agency is looking for a customer relationship management (CRM) system, the kind of software that holds a company's accounts, contacts and deals. She already spends much of her working day in Claude and wonders whether any such system is available there.

One that is listed in the Claude marketplace is Lightfield. Its listing, at claude.com/marketplace/plugins/lightfield, describes it as a "CRM that remembers everything and works for you." That phrase is the listing's own description of the product. The listing also says that users can access and manage their CRM directly from Claude through natural language. To connect it, she opens the Lightfield page in the marketplace and selects "Add to Claude," which opens in a new tab.